An on-call engineer is tired of how long it takes to identify an incident, and asks whether any tool has reported a measurable gain. Anthropic's LaunchNotes case study gives one figure. It says that teams using Graph, the LaunchNotes developer productivity product built on Claude in Amazon Bedrock, achieved up to 5x faster incident identification for site reliability engineering (SRE) teams. Graph combines data from GitHub, Jira, and Linear with Claude's analysis. Two limits apply when the engineer quotes the number to colleagues. The case study's detailed wording is "up to 5x," so the figure is a ceiling. It also concerns the time to identify an incident, and the case study reports it specifically for SRE teams.